**When a ready async result should wait**

Suppose a test run that your application marked as running through async tools on the Claude Messages API has just finished. The newest response, however, paused with a server tool or MCP connector call that has no result yet. Keep the test outcome for now. Return the paused response as the last entry in `messages`, adding no `user` message, and deliver the outcome once a response arrives that isn't paused. This handling applies when `stop_reason` is `pause_turn` and a `server_tool_use` or `mcp_tool_use` call is unfinished.